Each step of a genealogy research assistant depends on the one before: find the marriage record, use it to locate the parish, then search that parish's baptisms. Its developer is considering a lead Claude model that passes these steps to cheaper helper models, a design called the orchestrator strategy.

A single model at lower effort is the better fit here. Anthropic measured work that is one dependent chain, or that fits in a single context without a long cost tail. In every such case measured on earlier models (the harder BrowseComp set and DeepWideSearch), the orchestrator's own model running alone at lower effort came out ahead of delegation. Independent external work reports the same pattern. The developer should take the model intended as orchestrator, run it alone across effort levels on real genealogy tasks, and plot score against spend before building any subagents.